Two kinds of requests fill the test folder of a sheet-music practice coach on Claude Haiku 5.5: opening messages from new students, and follow-ups sent through a helper that removes Claude's reasoning to keep payloads small. None of them ever reports a problem.

Neither kind can. Preserved thinking, which Claude Haiku 5.5 has, works by verifying each replayed `thinking` block against the conversation recorded in its `signature`. The first request of a conversation replays no thinking by definition, because no assistant turn exists yet. A harness (the code that assembles requests) that strips thinking before sending leaves the Claude API nothing to check.

To learn whether the coach's history handling breaks earlier reasoning, the developer needs later-turn requests that still carry their `thinking` blocks. Running `drop_block_probe.py` with `--dry-run` prints how many blocks a capture will replay.